Counsel whose house positions have changed since setup have three routes for getting the change into the Litigation Counsel Plugin (litigation-legal) from Anthropic's claude-for-legal repository. They can ask a skill to record the new position, open the file and edit it by hand, or run setup again. All three routes change the same thing: the plugin's practice profile, a `CLAUDE.md` file kept in the folder `~/.claude/plugins/config/claude-for-legal/litigation-legal/`.